A principal investigator is about to send her finished protocol to collaborators. The file still opens with introductory guidance and a long list of links to regulations, and she has not yet built a contents page.

Her draft follows the clinical trial protocol template in the clinical-trial-protocol skill, a Claude Code skill in Anthropic's anthropics/healthcare repository. The template says that two parts come out before the protocol is finalized and distributed. One is the Preface, which opens with "Remove this **Preface** before finalizing and distributing the clinical trial protocol." The other is Resources, the list of links to material such as 21 CFR Part 312 and FDA guidance documents, which carries a matching instruction.

For the contents page, the template notes that its section headers include formatting to generate a table of contents. She deletes the Preface and Resources and relies on those headers.